**In the NIH/FDA protocol template's sample language on stopping the intervention, who decides what happens when a new clinical finding turns up?**

The investigator or a qualified designee decides. In the example text for Section 7.1 of the template bundled with Anthropic's clinical-trial-protocol skill, that person determines whether participant management needs to change when a clinically significant finding is identified after enrollment. Such findings include, but are not limited to, changes from baseline. Any new clinically relevant finding is reported as an adverse event (AE). The same example states that discontinuation from the study intervention does not mean discontinuation from the study, so the remaining study procedures should be completed as the protocol indicates.